Choosing a different project is the advice when an assumption rated 5, very unlikely on a 1-5 risk scale, sits three years out. For assumptions at level 4-5 more generally, which count as high-risk, Claude is to help the user work out mitigation strategies one by one. The first is a rule of thumb and the second is Phase 5, Risk Mitigation Strategies; both come from the Risk Assessment and Assumption Analysis skill in the Bio-Research plugin of Anthropic's knowledge-work-plugins repository.